**Q: A colleague told me Claude Academy has a single nonprofit guide that everyone on staff should go through, admins included. Which one is it?**

There are actually two nonprofit tutorials on Claude Academy, and their titles name different audiences.

"Claude for nonprofits partnership guide for all users" takes 2 minutes and is the one for your staff in general. "Claude for nonprofits partnership success guide for admins" takes 4 minutes and is aimed at administrators. Your colleague likely meant the 2-minute guide for all users. Send that one to everyone, and point whoever administers Claude at your nonprofit to the 4-minute success guide as well.